**Q: People keep telling me we "should probably care" about one AI regulation or another. If I mention that while setting up Anthropic's ai-governance-legal plugin, will it simply add those laws to our profile?**

It is instructed not to. The cold-start-interview skill, which runs the setup interview for the AI Governance plugin in the claude-for-legal repository, tells Claude not to assume that any specific AI regulatory regime applies to a company. The skill itself notes that companies often get told they "should probably care" about a given regime. Before treating one as in scope, Claude is to research whether it actually reaches the company, looking at three things: jurisdictional nexus (the company's connection to the regulating jurisdiction), threshold, and system category.